**Spotting missing integrations, repeated work, and good examples in Claude usage**

Many sessions may stall on the same obstacle, teammates may rebuild the same workflow over and over, and a session that produced a batch of account briefs may go unnoticed by everyone else. One Claude Enterprise feature brings all three to light. It names the recurring obstacle, which an admin can often clear within minutes by enabling a connector or setting; it offers a starting prompt to turn the repeated workflow into a shared skill; and it shows sessions others can follow. That feature is smart reports, which is not meant for judging individuals or for employment decisions.